**How AI changes the definition of a founder**

Chapter 02 of Anthropic's "The founder's playbook: Building an AI-native startup" is titled "What it means to be a founder is changing." It begins from an older division of labor in which founders were defined by what they could do. Technical founders wrote code, and non-technical founders ran business ops and closed deals. The playbook argues that the models, systems and AI agents available to founders in 2026 have dissolved the wall between "people who can build" and "people with ideas worth building."

The effect runs in both directions. Someone with no engineering background can now build production software that brings an idea to life. A technically adept founder with little business knowledge can, the playbook says, easily produce a go-to-market strategy, a financial model and a highly polished pitch deck.

The daily job changes as well. Founders historically spent most of their time in execution mode, which meant writing code, managing people and handling day-to-day operational work. In an AI-native startup the role becomes much less individual contributor and much more orchestrator of agents. Agents, as the playbook defines them, are specialized AI assistants that can read files, run commands, execute code and even browse the web. The founder's attention moves toward generating ideas and directing the systems that carry them out: AI agents, tools and whatever small team exists.

Of all the results of treating AI as central infrastructure, the playbook calls one the most revolutionary: unblocking non-technical founders who have subject matter expertise. Its reasoning is that a founding pool extending beyond engineers produces startups built by people with radically different lived experiences. Those founders solve real problems that the traditional tech-founder pipeline never prioritized, or perhaps never even noticed.